**The MCP Inspector already has an origin allow-list. Isn't checking the `Host` header on top of that redundant?**

No, the `Host` check covers a request that the origin list can't. A same-origin `GET /` carries no `Origin` header, so the origin allow-list never sees it. That request matters because the MCP Inspector injects its per-launch session token into `index.html` on every page load, as `window.__INSPECTOR_API_TOKEN__`, and the token guards the `/api/*` routes of a backend that can spawn processes on your machine.

A DNS-rebinding page, meaning a hostile site whose hostname is repointed at your machine, could otherwise load that page and read the token. The `Host` allow-list runs ahead of every route and returns `403` for hosts it doesn't allow, which is what stops it.